# Reading the in-app sign-in rows of `/status` in Claude Code

An organization that manages Claude Code from the Enterprise Admin Console can have developers sign in to its cloud provider from inside Claude Code. This second sign-in, made in addition to the organization sign-in, is called in-app sign-in. An administrator verifies it by having a developer run `/status` in Claude Code and read out the **Google Cloud sign-in** or **Microsoft Foundry sign-in** row.

| In-app sign-in | Row | Always shown after success | Account shown |
| - | - | - | - |
| Google | **Google Cloud sign-in** | `signed in`, `accounts.google.com` | The developer's Google account. Where the admin filled in **Google OAuth scopes**, it appears if the scopes include `openid` and `email`. |
| Workforce Identity | **Google Cloud sign-in** | `signed in`, the identity provider's host | The sign-in name, if the provider's ID token carries an `email`, `preferred_username`, `upn`, or `unique_name` claim |
| Entra ID | **Microsoft Foundry sign-in** | `signed in`, `login.microsoftonline.com` | The Microsoft Entra ID account, if Microsoft's access token names it |

Google and Workforce Identity share one row, so the host tells them apart: Google's own address for the first, and the organization's identity provider for the second.

One configuration produces neither row. When the sign-in flow of in-app Workforce Identity or Entra ID sign-in is `broker`, and the admin hasn't allowed browser sign-in in place of the broker, the developer's own cloud credentials sign the model requests. `/status` explains this in a different row, **Managed settings (remote)**, which reads `your admin can allow browser sign-in on the admin console's Claude Code page`.